**Q: Hi! I added a neat feature to the Anthropic SDK for Python and was going to write a usage section in the README, or at least link to a guide from there. Where should that go?**

Not in `README.md`. The SDK's CLAUDE.md contributor guide keeps documentation out of that file, and the rule covers links as well as text. Contributors don't add documentation there, don't add links to individual docs pages, and don't add links to the Markdown guides in the repository. The only documentation link the README carries is the one to the docs site.

Documentation goes on platform.claude.com/docs.